Claude Tag in Slack changed how it decides whether to respond in a beta update that Anthropic announced on August 13, 2026. Before the update, it judged each Slack message on its own. Since the update, it draws on three things: context from across the entire channel, its memory, and the user's standing instructions. The update is listed for Team and Enterprise accounts.